A scheduled task makes NDA triage repeatable in Claude Cowork. Open Scheduled in the sidebar, or ask Claude to run your customized /review skill with this prompt:

```
Set up a scheduled task for weekdays at 9am: run /review on every file in NDAs/Intake that wasn't there on the last run. Route cleared NDAs to DocuSign for signature and move them to NDAs/Processed. For anything with exceptions, write the triage card to NDAs/Exceptions and post the list to #legal-nda-review in Slack so counsel picks it up.
```

The executed copy of a cleared NDA lands wherever your DocuSign envelope settings already send it.